SEP-1699, titled "Support SSE polling via server-side disconnect", is a Standards Track proposal for the Model Context Protocol (MCP). Jonathan Hefner authored it, and it was created on 2025-10-22. The proposal modifies MCP's Streamable HTTP transport, in which servers can stream messages to clients using server-sent events (SSE). Its aim is to reduce problems caused by long-running connections and to address issues with resumability. The SEP is Final and records the design as accepted, so the current MCP specification governs present-day requirements.